**I want Claude Fable 5.1 to run mostly on its own, but it has to check with a person before it emails customers. Does that mean the autonomy prompt is off the table?**

No. The autonomy block, the system prompt text starting "You are operating autonomously," can coexist with required checkpoints. Keep its opening, which says the user isn't watching, exactly as written, then insert a sentence right after it that names the confirmations your product needs, such as approval before any customer email goes out.

One side effect deserves testing: with this block in place, Claude Fable 5.1 can become less inclined to ask clarifying questions about ambiguous requests. Check that trade-off on tasks from your own workload.